**Q: Got a handful of Confluence account IDs. How do I look those people up, and see their groups?**

Three endpoints in the Confluence Cloud v1 REST API cover this, and all of them take an `accountId` parameter, according to the confluence-api skill's reference in Anthropic's claude-tag-plugins repository:

```
GET /rest/api/user            # one user
GET /rest/api/user/bulk       # multiple users
GET /rest/api/user/memberof   # groups a user belongs to
```

For a single person, pass that person's `accountId` to `/rest/api/user`. For your handful, use `/rest/api/user/bulk`, where `accountId` is a comma-separated list. Group membership comes from `/rest/api/user/memberof`, which lists the groups that the user with the given `accountId` belongs to.